**Q: I'm new to all this. My lab has a Claude Team plan and I work on a Linux machine. Can I start using Claude Science, or is there something I need to sort out first?**

Your platform and plan both qualify, but there is one step to handle. Anthropic announced on June 30, 2026 that the beta of Claude Science, its app for research work, is on macOS and Linux for Pro, Max, Team, and Enterprise plans. On Team and Enterprise plans, an admin has to enable it. Since your lab is on Team, ask your admin to turn Claude Science on. Anthropic states that admin requirement for Team and Enterprise only, and macOS and Linux are the two operating systems it names for the beta.